How much did code execution cost a Claude Console organization? The usage endpoint of the legacy Usage and Cost API cannot say, because `/v1/organizations/usage_report/messages` omits code execution entirely. The figure is on the cost side instead. Request `/v1/organizations/cost_report` with `group_by[]=description`, then read the amounts whose description is `Code Execution Usage`.